A capacity planner is estimating how much storage his tracing backend will need. He has been told there is a per-span cap on content, but he does not know which data that word covers. His agents call tools that return large results, so the definition matters to his estimate.

The cap appears in the Anthropic Terraform provider as `traces.max_content_bytes`, a read-only field of the `anthropic_telemetry_destination` data source, which describes an OpenTelemetry destination. For this field, "content" means model prompts and responses, and tool inputs and outputs. The large tool results he is thinking about count as content, just as prompts and responses do. The field gives the most bytes of that content one exported span can contain, or `null` if only the API's maximum applies, and the API shortens longer content to this size before delivering the span.